PR Steward in Claude Code skips two kinds of GitHub pull requests based on where they come from: those opened from a fork, and those whose author lacks write access to the repository. PR Steward doesn't start on them, so on these pull requests you fix failing checks and answer review comments yourself.